**Reference card: preserved thinking by model and platform**

Preserved thinking is a stable Claude Platform feature. It determines whether a model can use a thinking block that application code sends back from an earlier turn. On the nine supported models, each block is bound to the content before it (`system`, `tools` and all earlier messages) and to the model, because any given model reads only some other models' blocks. A third binding, to an account, applies to certain models.

| Model ID | Listed as working only in the producing account or a linked one |
| --- | --- |
| `claude-fable-5-2` | Yes |
| `claude-mythos-5-2` | Yes |
| `claude-fable-5-1` | Not listed |
| `claude-mythos-5-1` | Not listed |
| `claude-opus-5-6` | Yes |
| `claude-opus-5-5` | Not listed |
| `claude-sonnet-5-6` | Yes |
| `claude-sonnet-5-5` | Yes |
| `claude-haiku-5-5` | Yes |

For the six models marked Yes, a request from any other account doesn't fail because of those blocks. The API drops them and charges nothing for them. For example, thinking that Claude Haiku 5.5 wrote under one team's account is dropped when an unlinked account resends the conversation. Which boundary counts as an account varies by platform.

The feature is stable on each of these platforms:

- Claude API
- Amazon Bedrock
- Amazon Bedrock (bedrock-runtime)
- Claude Platform on AWS
- Claude Models on Google Cloud (Anthropic managed)
- Claude Models on Google Cloud (Google managed)
- Microsoft Foundry